Volunteers at a zoo ask a training app about their duties. The coordinator has handed the developer a PDF handbook, a text file of animal biographies and a feeding checklist stored as separate items. Each answer should name its evidence, and the developer must decide how to send each kind of material.

The Claude API's citations feature accepts three document formats, which match these inputs:

- **PDF** suits the handbook. The API extracts its text and automatically chunks it into sentences.
- **Plain text** suits the biographies, which are also chunked into sentences by default.
- **Custom content** suits the checklist. The developer supplies content blocks, and the API uses them as they are with no further chunking.

A chunk is the smallest piece that a citation can point to. Every document in the request needs `citations.enabled=true`.